Navigation and tabs are covered by `navigate`, `list_tabs`, `new_tab`, `switch_tab` and `close_tab`. Reading and locating use `read_page`, `get_page_text`, `read_console`, `read_network`, `find`, `screenshot` and `zoom`. Pointer members are `left_click`, `right_click`, `middle_click`, `double_click`, `triple_click`, `hover`, `left_click_drag`, `left_mouse_down`, `left_mouse_up`, `mouse_move`, `scroll` and `scroll_to`. The rest are `form_input`, `file_upload`, `type`, `key`, `hold_key`, `wait` and `javascript_exec`. Together they make up the Anthropic TypeScript SDK's beta browser toolset, `browser_toolset_20260801`.